Before release, the developer of an esports coaching bot on Claude Opus 5.5 wants staging to fail loudly whenever the app alters old match notes. A deliberately altered conversation goes through without complaint, which proves nothing.

The relevant mechanism is the history-editing check, a 400 raised when a thinking block (earlier model reasoning) is sent back after the system prompt, tool list or an earlier message changed. On Claude Opus 5.5, Claude Fable 5.1, and Claude Mythos 5.1 outside the Claude API, Vertex and Foundry, a request with `prefix_mismatch_behavior` unset may or may not get that 400. Setting it to `"error"` always produces the 400 when history changed:

```
anthropic-beta: thinking-binding-controls-2026-08-01
thinking.block_binding.prefix_mismatch_behavior: "error"
```

The field is in beta and is itself rejected without that header. The beta is available on the Claude API, Claude Platform on AWS, Bedrock and Vertex, and is unconfirmed on Foundry.